**I've set up a few connectors before and like to know the tool surface in advance. What tools does the Zoho Mail MCP connector expose?**

The Claude marketplace listing for the Zoho Mail MCP connector, which lets AI assistants access and manage email using natural language, shows four tools:

- `ZohoMCP_executeTool`
- `ZohoMCP_getFeatures`
- `ZohoMCP_getSchema`
- `ZohoMCP_listTools`

All four names start with the prefix `ZohoMCP_`. None is named after a single mail action such as searching or sending, even though the connector is described as able to search, read, organize and manage emails, folders and contacts, and to send emails when it has the required permissions. The listing gives only the tool names, without descriptions or parameters.